Dmitri maintains a shared repository and committed a settings change so that all contributors' terminal sessions would be reachable from their phones. Teammates report that nothing changed.

He set Claude Code's `remoteControlAtStartup` key, which auto-connects sessions to Remote Control (the link between a local session and claude.ai/code or the Claude app), in the wrong place. In project or local settings, meaning `.claude/settings.json` and `.claude/settings.local.json`, Claude Code disregards a `true`. A checked-in file therefore cannot switch Remote Control on for everybody who opens the repository.

The opposite value does work there. This entry turns auto-connect off for the repository, and it wins even against a managed `true`:

```json
{
  "remoteControlAtStartup": false
}
```